Victor, a real estate agent, assumed that approving each sign-in with his fingerprint meant his listing-service password would never leave his own phone. He also wondered whether storing it would teach future Claude models anything.

For Claude's saved logins, in beta and rolling out gradually on Pro, Max, and Ultra plans in the US, the place where the password gets typed depends on the browser. When Claude works in the cloud browser, the password is entered into a browser running on Anthropic's servers. The permission mode doesn't alter this. It happens with "Ask every time," where Victor approves sign-ins with his passkey, and equally with "Always allow," where Claude can sign in unprompted. So his first assumption was wrong. As for his second question, Anthropic does not train its models on saved passwords.